**Q: One of our customers wants to keep their own bucket and KMS key for Enterprise Frontier Safeguards on Amazon Bedrock. They asked whether we need read access to the whole bucket. What's the real list?**

Whole-bucket access isn't needed. The end customer grants your platform's AWS role these permissions:

| Resource | Permissions |
| --- | --- |
| Only `amazon-bedrock-retention-storage-validation/*` in the bucket | `s3:GetObject`, `s3:PutObject` |
| The KMS key | `kms:GenerateDataKey`, `kms:Decrypt` |

The purpose is to let you save the bucket on the customer's Bedrock project, the isolated project in your AWS account that serves their Enterprise Frontier Safeguards (EFS) traffic. The two S3 permissions are confined to that single validation prefix, while the two KMS permissions apply to the key.